# Keep each CVP tier in its own container

Henrik administers Claude Console for a software vendor whose security department was cleared for both defensive and offensive work. To save effort, he plans one shared workspace where everybody gets everything.

His organization holds two tiers of the Cyber Verification Program (CVP), which adjusts Claude's cyber safeguards according to tier. The three tiers are Defense Access, Red Team Access, and Specialized Access. An organization approved for more than one should treat each grant like any other privileged access, and keep each grant in its own workspace, role, or cloud account.

For Henrik, that means one Console workspace for Defense Access and a different one for Red Team Access, each holding only the users who should have that tier. Neither can be the Default workspace. A Claude Enterprise organization separates grants by custom role instead.